**Projects in Claude: purpose and creation**

A project in Claude keeps the files and instructions you reuse in one place, and every chat started there uses them. To create one:

1. Open **Projects** and click **New project**.
2. Name the project.
3. If a **Project coordinator** switch appears, make sure it is off, so the project can be shared with your team.
4. Click **Create project**.

Sharing the project afterwards needs a Team or Enterprise plan.